The staleness check in Claude Platform's eval health checklist poses one question about eval cases that reference live facts: when were the gold answers, the expected answers used for grading, last verified? Live facts include prices, dates, API responses and library versions. If the answer key has fallen out of date, a response that is currently correct is marked wrong against it.